A user who wants Claude to report on CRM (customer relationship management) performance, rank it, compare it or show its trends has a dedicated skill for that in the Windsor.ai for CRM plugin. The analysis can run across HubSpot, Salesforce, Pipedrive, GoHighLevel, Zoho CRM and ActiveCampaign, and it goes through Windsor.ai. In the plugin's Claude marketplace listing, the skill is named `crm-insights`.